Anthropic SDK middleware has the status Available for the Messages API on four partner platforms: Amazon Bedrock, Amazon Bedrock (bedrock-runtime), Claude Models on Google Cloud (Google managed) and Microsoft Foundry. All models are covered on each of them. Middleware is the SDK's interceptor hook, which runs your code before the HTTP client sends a request and after it receives the response.